**TTL and notifications under SEP-2549**

The TTL (time-to-live) freshness hint introduced by the Model Context Protocol (MCP) proposal SEP-2549 supplements the existing server-push notification mechanism and does not replace it. Both can coexist: a server can return `ttlMs` on a `tools/list` result and still send `notifications/tools/list_changed` when its tools change. SEP-2549 was created on 2026-04-09 and has Final status, so it describes the design as accepted, while the current MCP specification holds the authoritative requirements.